**Comparison: disabled, stopped, retired and user-only in Claude Code**

Claude Code has several ways of saying that Claude cannot use a capability right now. Four of them are easy to confuse, and the remedies do not carry over from one to another.

| State | Message | Applies to | Remedy |
| :- | :- | :- | :- |
| Disabled | `MCP server "<name>" is disabled — re-enable it via /mcp to use its tools` | An MCP server | Turn it back on with `/mcp` |
| Stopped | `MCP server "<name>" has stopped. Call one of its tools or reconnect it.` | An MCP server | Call one of its tools, or reconnect it |
| Retired | `Anthropic retired the Documents server` | The Documents MCP server | Uninstall the Documents plugin, or remove the server |
| User-only | `Claude couldn't run /<name>. It runs only when you type it at the prompt.` | A skill | Type the skill's command yourself |

Disabled and stopped both describe a server that can return to service. A disabled server has to be re-enabled through `/mcp` before its tools work, while a stopped one offers a choice between a tool call and a reconnect.

Retirement points the other way. The response to the Documents message is removal, either of the Documents plugin or of the Documents MCP server.

The user-only message involves no MCP server. It concerns a skill, invoked as `/<name>`, that Claude is not able to invoke. The skill still runs when you type its command at the prompt.